**Registering `AnthropicClient` in my dependency-injection container. I figured it's a lightweight config object, so a new instance per injection is harmless?**

Register it as a singleton. An Anthropic Java SDK client carries a connection pool and thread pools, and those are more efficient when requests share them, so an application shouldn't create more than one client.

A component that temporarily needs other settings does not require building another client either. `withOptions()` gives it a modified configuration on top of the same connection and thread pools, and the shared client is unaffected:

```java
AnthropicClient client = AnthropicOkHttpClient.fromEnv(); // the singleton

AnthropicClient clientWithOptions = client.withOptions(optionsBuilder -> {
    optionsBuilder.maxRetries(42);
});
```